**Q: Turbooffice plugin for Claude: which skills come with it?**

The Claude marketplace listing for Turbooffice, the plugin for working real estate deals in TurboOffice, shows skills that include `account`, `agreement-terms`, `cma`, `contract`, `deal` and `forms`. Each one covers a different area. `account` concerns your own TurboOffice account, `agreement-terms` a deal's pricing and agreement period, and `cma` pricing a home from nearby sales. `contract` works on existing offers, `deal` on the deal with its clients and photos, and `forms` on brokerage library forms that no other skill composes.